How long is it reasonable to wait? A developer at a translation agency keeps refreshing the logs, expecting the service in front of the glossary tools to announce that it has picked up a new certificate. Nothing new appears.

For a Claude Enterprise MCP tunnel on Docker Compose, the limit is 2 minutes. When switching to a certificate authority (CA) that setup added, and once the stored certificate has passed `openssl verify` with `OK`, the developer reruns this command in the deployment directory:

```bash
docker compose logs --since 1h mcp-proxy
```

The expected line is `TLS certificate reloaded`, dated after setup ran. If it is still missing after 2 minutes, the fallback is to create the proxy and tunnel client containers again. Any added hosts then need a copy of the new certificate. These steps cover research preview tunnels only from release 3.0.0.